**Worked example: retrying a truncated turn with the Java tool runner**

A request for a detailed weather report on every major US city can exceed a 1024-token output limit. The beta tool runner in the Claude Java SDK, which automates the loop of tool calls and results, lets you discard such a response and resend the turn with more room. Here `getWeather` is a previously defined tool and the model is Claude Opus 5.6.

```java
BetaToolRunner runner = client.beta()
    .messages()
    .toolRunner(ToolRunnerCreateParams.builder()
        .initialMessageParams(MessageCreateParams.builder()
            .model(Model.CLAUDE_OPUS_5_6)
            .maxTokens(1024)
            .addUserMessage("Give me a detailed weather report for every major US city.")
            .addTool(getWeather)
            .build())
        .maxIterations(10L)
        .build());

long ceiling = 8192;

for (BetaMessage message : runner) {
    if (BetaStopReason.MAX_TOKENS.equals(message.stopReason().orElse(null))) {
        long current = runner.params().maxTokens();
        if (current >= ceiling) {
            break;
        }
        long doubled = Math.min(current * 2, ceiling);
        runner.setNextParams(runner.params().toBuilder()
            .maxTokens(doubled)
            .build());
    }
}
```

Suppose every attempt is cut off. On the first pass, `runner.params()` reports a limit of 1024, and `setNextParams()` replaces it with 2048. Because that setter ran inside the loop, the runner skips its automatic append, throws away the message it just yielded, and sends your parameters as given. The same conversation prefix goes out again with the larger budget. Later passes raise the limit to 4096 and then 8192, and a truncation at 8192 triggers the `break`. That ceiling is a value chosen for the example.

Turns that finish normally never enter the `if` block. The runner appends tool-call turns by itself and exits once a response has no more tool calls. Restricting the mutation to the `max_tokens` branch is what lets the loop converge, and `maxIterations(10L)` bounds it as well.